**Before I promise the team full Claude Code coverage from Compliance API transcripts: does it matter how people sign in or where they run it?**

Both matter. Compliance API session transcripts leave out three kinds of Claude Code session:

- sessions authenticated with a Claude Console Developer API key
- sessions run through a third-party cloud platform: Amazon Bedrock, Google Cloud, or Microsoft Foundry
- Claude Code cloud sessions, which run on cloud infrastructure instead of the user's machine, including cloud scheduled tasks (formerly called routines)

The last item has an exception. A cloud session that belongs to a project in the new projects experience is captured, and coverage of that experience is in beta. Claude Code run on a user's machine under their Claude Enterprise account is what the local session endpoints return.